While porting a chess-commentary service to Claude Opus 5.6, a developer searches for the place to put the number that used to cap reasoning. The old code passed `budget_tokens` on every call.

There is no such place in adaptive thinking, the mode in which Claude determines for each request whether to think and for how long. It takes no `budget_tokens` and has no fixed thinking budget. A quiet opening move can get no thinking block, and a sharp endgame can get a long one. Code that sets a budget has to be moved over by following Anthropic's extended thinking migration guidance. The adaptive request in the Python SDK carries only the type:

```python
import anthropic

client = anthropic.Anthropic()

response = client.messages.create(
    model="claude-opus-5-6",
    max_tokens=16000,
    thinking={"type": "adaptive"},
    messages=[{"role": "user", "content": "Annotate this endgame."}],
)
```

Effort is the main control over depth.